Printing `anthropic.__version__` tells you which version of the Anthropic Python SDK the running Python process has loaded:

```python
import anthropic

print(anthropic.__version__)
```

The value reflects the version in use at runtime, which can differ from the one you believe you installed. It is also a clue to the Claude API version of your requests, because that API version is determined by the SDK's major version number.